The board of a regional water utility is about to approve a budget for a tool that scans control-system firmware for weaknesses. The developer leading the build picked Claude Mythos 5, and a board member asks what safety testing stands behind that model. Searching for a Mythos-only report, the developer keeps landing on material that also names Claude Fable 5.

The shared document is the right one. Anthropic publishes a single system card for the two models, covering the safety evaluations and deployment decisions for both Claude Mythos 5 and Claude Fable 5. Mythos 5 is the same model as Fable 5, offered for defensive cybersecurity work only to organizations verified through Anthropic's verification programs.

The developer can hand the board this address: https://www.anthropic.com/claude-fable-5-mythos-5-system-card. A team building on Claude Fable 5 would use the same link.